**What do I need in place before a self-hosted scheduled agent can have a memory store?**

*Prerequisites only, please. Claude Managed Agents.*

There are two. First, an SDK worker is required for `memory_store` resources on a deployment that targets a self-hosted environment. Second, you have to attach the store through the API or the SDK, because the Console's deployment form doesn't offer memory stores for self-hosted environments. Direct API requests need the `anthropic-beta: managed-agents-2026-04-01` header, since scheduled deployments are in beta; the SDK sets it on `client.beta.deployments.*` calls. This support does not extend to `file` or `github_repository` resources, which need a cloud environment.